While tracing a fault in a data pipeline, an analyst named Rafael has Claude Code run a command that produces an enormous amount of output. The result is saved to a file on his laptop, and he has two questions: how large can that file grow, and how would he know whether it holds everything?

Both answers come from Claude Code 2.1.265. That release added a 1 GB cap on tool results saved to disk, where a tool result is the output that a tool call such as a command returns. If a saved file is cut short, the preview shown in the conversation says that it was truncated. Before trusting the file as the complete output, Rafael reads the in-conversation preview and looks for that notice.